Lena runs a museum audio-guide app that answers visitors' questions from curators' notes. She wants every answer to point to the sentence behind it, and she assumes this means hunting for a special Claude model built for quoting sources and then retesting all her prompts on it.

No special model is involved. Citations, the Claude API feature that returns the exact passages supporting each claim in a response, is available on every Claude model. The supported list includes `claude-opus-5-6`, `claude-sonnet-5-6` and `claude-haiku-5-5`, among others. Lena keeps her current model and switches the feature on in the document block of her Messages API request, shown here with the Python SDK:

```python
client = anthropic.Anthropic()

response = client.messages.create(
    model="claude-haiku-5-5",
    max_tokens=1024,
    messages=[{
        "role": "user",
        "content": [
            {
                "type": "document",
                "source": {
                    "type": "text",
                    "media_type": "text/plain",
                    "data": "The vase is made of bronze.",
                },
                "title": "Curator notes",
                "citations": {"enabled": True},
            },
            {"type": "text", "text": "What is the vase made of?"},
        ],
    }],
)
```